Two phases of a dynamic workflow in Claude Managed Agents (beta) may share a name, so a client tracking them should key on each phase's `id`. A phase closing is also no evidence that its work was completed: start and end events mark only what is open, and the run's outcome comes from `workflow_run.status_ended`. Pairing ends with starts by order is unsafe, because the API doesn't promise that phases run one at a time. The reliable link is the `phase_started_id` value on `workflow_run.phase_ended`.